**Q: I exported `CLAUDE_CODE_EVEN_MORE_DANGEROUSLY_SKIP_PERMISSIONS` before launching, so my background sessions and agent team panes inherit it, don't they?**

They don't. Sessions that Claude Code starts on your behalf begin without the variable. That covers background sessions, agent team teammates in split panes, and sessions created by a Remote Control server. In all three, `rm` and `rmdir` commands that target critical paths keep their usual prompt or denial.

To get unprompted removals, start `claude` from your own shell in `bypassPermissions` mode, on Claude Code v2.1.311 or later. A command such as `rm -rf ~` can then run without asking you, which is why the variable is meant only for an isolated environment whose contents you can afford to lose.